**Q: How do I tell the MCP client which fields I want the user to fill in? I'd like it to check the answers before they reach my server.**

Describe them in `requestedSchema`. In the 2026-07-28 Model Context Protocol (MCP) specification, a form mode elicitation request, which collects structured data through the client, MUST either specify `mode: "form"` or omit `mode`, and it must include `requestedSchema`. That object defines the structure of the expected response in a restricted subset of JSON Schema:

```json
"requestedSchema": {
  "type": "object",
  "properties": {
    "email": {
      "type": "string",
      "format": "email",
      "description": "Your email address"
    }
  },
  "required": ["email"]
}
```

Clients can use the schema to generate an input form, validate the user's input before sending it, and give the user better guidance.